More than 700 law firms and in-house teams, with thousands of patent attorneys among them, use a patent AI product in which Claude does the heavy reading, searching and drafting, along with much of the reasoning. Every decision stays with the attorney. The product comes from Solve Intelligence, and the adoption figures are those given in Anthropic's case study about the company.